Before choosing a model for a release-notes generator, a developer at a project-management company has two questions from her manager. Does this model, on the platform they use, mark its text as AI-generated? And where can the team read up on how that marking works? Her current answer is a spreadsheet of guesses.

Both questions concern Anthropic's text watermark, which text from supported Claude models carries, and each has its own reference:

- **Coverage:** the support article "How Claude marks AI-generated content" lists the covered models and platforms, at https://support.claude.com/en/articles/16266773-how-claude-marks-ai-generated-content.
- **Background:** Anthropic's post "How Claude's text watermark works" is at https://www.anthropic.com/news/claude-text-watermark.

She looks up her model and her platform in the support article, since it covers both, and forwards the post to her manager for context.